# Meeting Minutes: Claude Sonnet Models on Google Cloud

**Item 1: whose retirement dates apply.** Ines explained that Claude is offered on Google Cloud in two forms. Claude Models on Google Cloud (Anthropic managed) is one of four Anthropic-operated platforms, together with the Claude API, Claude Platform on AWS and Microsoft Foundry. All four follow Anthropic's model deprecations page, which lists any platform-specific date beside the platform's name. Claude Models on Google Cloud (Google managed) is partner-operated and sets its own schedule, so a model's status and dates can differ there. The search team uses the Anthropic managed form, and the analytics team uses the Google managed form.

**Item 2: old Sonnet IDs in shared templates.** Kwame found three IDs, all retired on Anthropic-operated platforms, where requests to them fail.

| Model | Deprecated | Retired |
| --- | --- | --- |
| `claude-3-7-sonnet-20250219` | October 28, 2025 | February 19, 2026 |
| `claude-sonnet-4-20250514` | April 14, 2026 | June 15, 2026 |
| `claude-sonnet-4-5-20250929` | September 30, 2026 | November 30, 2026 |

These dates settle the matter for the search team. They do not describe the analytics team's platform.

**Item 3: candidates for the search team.** Four Sonnet models are Active, meaning fully supported and recommended. Their tentative retirement dates are not sooner than February 17, 2027 for `claude-sonnet-4-6`, June 30, 2027 for `claude-sonnet-5`, September 28, 2027 for `claude-sonnet-5-5`, and December 21, 2027 for `claude-sonnet-5-6`. Ines noted that `claude-sonnet-5-6` is the recommended replacement for Claude Sonnet 4.5.

**Actions.**

- Kwame removes the three retired IDs from the search team's templates.
- The search team tests `claude-sonnet-5-6` on its own tasks.
- The analytics team reads the model table for Claude Models on Google Cloud (Google managed) and reports each model's status.